`whenToUse` is one field of the JSON agent configuration in the plugin-dev AI-Assisted Agent Generation Template for Claude Code plugin agents. It is written as flat prose. The text begins with "Use this agent when...", lists typical triggers, and closes by directing the reader to "When to invoke" in the agent body for worked scenarios:

```json
"whenToUse": "Use this agent when... Typical triggers include [scenario 1], [scenario 2], and [scenario 3]. See \"When to invoke\" in the agent body for worked scenarios."
```